A property management company has an agent on Claude Opus 4.7 that reads detailed floor-plan scans, clicks through an old desktop leasing program, consults a second model on tricky cases, and works within a set budget for each job. The team lead will not upgrade until each piece is confirmed on the newer model.

The May 28, 2026 release covered all four for Claude Opus 4.8. Computer use, task budgets, and the advisor tool, which calls on an advisor model, each gained support for Claude Opus 4.8 that day. For the scans, Claude Opus 4.8 supported high-resolution image input up to 2,576 pixels on the long edge, the same limit as Claude Opus 4.7. Image preparation sized for Claude Opus 4.7 therefore already matched the new model's limit. The model ID for the upgrade is `claude-opus-4-8`.